**Choosing between a one-hour and a five-minute prompt cache in Claude Code**

Users who wanted cached prompts to live for an hour got an opt-in on April 14, 2026, with Claude Code 2.1.108. The option covered access through an API key, Bedrock, Vertex, and Foundry, and its environment variable was `ENABLE_PROMPT_CACHING_1H`. Pinning the cache lifetime to 5 minutes took a second new variable, `FORCE_PROMPT_CACHING_5M`. Setups that already used `ENABLE_PROMPT_CACHING_1H_BEDROCK` kept working, because that name was still honored after its deprecation.